Two teams at a travel company share one organization on Claude Platform. A developer on the itinerary team is wiring a Ruby service to the Claude API using a key that covers the whole organization, and she needs her requests to say which workspace they are for.

The rule in the Anthropic Ruby SDK depends on the kind of key. When the API key is a personal key or a service account key scoped to the organization, the workspace ID must be sent in the `anthropic-workspace-id` request header. Her key fits that description, so the itinerary service puts its workspace's ID in that header. The SDK has a per-request option for selecting the workspace.

API keys are one way to authenticate among several. Workload Identity Federation is another of the available authentication options.